**Claude Haiku 5.5 to Claude Sonnet 5.6: model-specific steps**

Claude Haiku 5.5 users who upgrade to Claude Sonnet 5.6 complete the steps shared by all starting models and add three:

1. Drop forced tool use in favor of `auto` and strict tools.
2. Find a replacement for any advisor that Claude Sonnet 5.6 rejects, and plan for encrypted advice.
3. Set batch requests to 128,000 output tokens or fewer.

Timing matters for some of the edits. A step that modifies the system prompt or the tools belongs in new conversations.